**Hardening the /on-brand skill**

The first /on-brand skill that Claude writes in Claude Cowork, a reusable command that enforces your brand rules, is a starting draft. Once you have a version that passes your own brand review, tell Claude to harden it:

```
Edit the /on-brand skill with my feedback.
```

Layer in your exception list, your sub-brand variations, your accessibility minimums and the phrasing you never want to see. A few minutes of conversation is enough for the skill to enforce your system from then on.